To get Claude's default behavior back in a Slack channel that already stores a reply mode, a caller sends `automatic`. Null does not work for this: a channel with a stored mode refuses it, and on a channel with no stored mode it has no effect. The reason is that a stored mode may be replaced with another but cannot be cleared. This rule is part of the description of `reply_mode` in the schema of the Anthropic Terraform provider's `anthropic_beta_claude_tag_slack_workspace` resource.